**Q: I'm in HR and fairly new to overtime math. My understanding is that commissions and attendance bonuses raise the rate used for overtime. Does the wage-hour-qa skill in Anthropic's employment-legal plugin treat them that way?**

Yes, it does. The skill states that non-discretionary bonuses belong in the Fair Labor Standards Act "regular rate," the hourly figure on which overtime is computed, citing 29 U.S.C. §207(e)(3) and 29 C.F.R. §778.211. Its list covers productivity bonuses, attendance bonuses, commissions, shift differentials, contest awards, and most "bonuses" a reasonable employee would expect as a matter of course.

To convert such a bonus into an hourly figure, the skill says to divide the bonus by the total hours worked in the bonus period. The result is the per-hour increase to the regular rate.